"A 503 is temporary, so wait a minute and resend." That rule sits in the token-renewal code of a customer-survey analyzer whose clients pay through Linked billing (Claude Platform OAuth, a beta service). It is unsafe, because a `5xx` from `auth.claude.com` can follow a refresh that took effect, and a replaced token arriving after 30 seconds ends the link.

Anthropic's Python refresh sample treats every `5xx` as possibly lost, with one exception. A refusal has three marks together: status `503`, `"type": "error"` at the top level of the JSON body, and a `retry-after` header.

```python
def is_lost(response: httpx2.Response) -> bool:
    if response.status_code < 500:
        return False
    refused = (
        response.status_code == 503
        and error_body(response).get("type") == "error"
        and "retry-after" in response.headers
    )
    return not refused
```

`error_body()` returns the parsed JSON object, or an empty dict. After a refusal nothing was revoked, so wait at least as long as `retry-after` says and resend. A `503` missing either mark counts as lost.